Supporting many kinds of sales task without one pipeline per task requires a model that follows complex system prompts precisely. Evaluating calls also requires reading subtext, such as telling "we're evaluating options" apart from "we're not in a position to move forward this quarter." Anthropic's case study of the AI sales platform Attention reports that Claude met both needs, consistently outperforming alternatives on intent. The Claude models that Attention integrated were Haiku, Sonnet and Opus.